**Prompt arguments in MCP**

Prompt arguments are the values that a Model Context Protocol (MCP) client supplies when it requests a prompt from a server. On the MCP server, the prompt is produced by a prompt function, and the client's arguments are passed to that function as keyword arguments. This is the mechanism behind variable interpolation. In a Python client, the arguments travel in the `args` dictionary of the `get_prompt` method:

```python
async def get_prompt(self, prompt_name, args: dict[str, str]):
    result = await self.session().get_prompt(prompt_name, args)
    return result.messages
```